An online furniture store has a backlog of customer reviews that a Java job should send to Claude for tagging. The developer's first version is a hand-written loop with its own queue, calling `client.messages().create(params)` once per review. He wants to hand the work over as a group and is searching the client object for a top-level entry point, without success.

Claude Platform offers Batch processing, also called message batches, and the Anthropic Java SDK supports it. The support sits one level below messages, under the `client.messages().batches()` namespace. He starts from the usual `AnthropicClient`, for example one created with `AnthropicOkHttpClient.fromEnv()`, calls `messages()`, and then calls `batches()` to reach the batch operations. The namespace is reached from the same client that his job already uses for single messages, which comes from the `com.anthropic:anthropic-java` artifact.